**Who wrote Anthropic's article on turning ideas into AI agents, and what is it for?**

"How Anthropic's engineers turn ideas into AI agents" was written by Abby Sticha and is dated December 7, 2026. It belongs to Anthropic's Notes from the Field series, in which Anthropic forward deployed engineers and technical deployment leads share best practices from real customer deployments. This article lays out the process that Anthropic's forward deployed engineering (FDE) team runs with customers to take a single agent from an idea to production. Its stated goal is to let enterprises run that same process with their own technical and business teams.